A solo trademark practitioner filled in his practice details some time ago, when they were stored in an older folder, and he would rather not retype them. The cold-start-interview skill of the ip-legal plugin, in Anthropic's anthropics/claude-for-legal repository, has a migration step for his case. It looks for a populated CLAUDE.md, meaning one without `[PLACEHOLDER]` markers, at the old cache path:

```
~/.claude/plugins/cache/claude-for-legal/ip-legal/*/CLAUDE.md
```

If such a file exists there but none exists at the config path, Claude is told to copy it forward to:

```
~/.claude/plugins/config/claude-for-legal/ip-legal/CLAUDE.md
```

The config path is where the practice profile, his record of how he does IP work, now lives. The skill also tells Claude to show him what was migrated. The copy happens only when the config path has no profile.